**What grtwo-docs publishes**

The grtwo-docs plugin for Claude accepts content in two formats, Markdown and HTML. It publishes that content as a grtwo-docs link, and the link can be either public or restricted. Every publish returns a URL that the user can share. The plugin's listing in the Claude marketplace on claude.com says that this publishing takes place without leaving the conversation.